Claude Console (`platform.claude.com`) is not where Compliance Access Keys are created. To get one for the Compliance API, go to claude.ai and open **API** under **Organization settings**. Claude Console also does not display a Claude Enterprise parent organization, the organization that centralizes identity, SSO and SCIM for a tenant. That parent carries no workloads, no Claude API keys and no Admin API keys.